`forceLoginMethod` restricts the kind of account people can use to log in to Claude Code. The string takes one of three values: `"claudeai"` for claude.ai sign-in, `"console"` for Claude Console sign-in, and `"gateway"`, which sends people to a cloud gateway instead of a first-party login. It is unset by default, leaving developers to pick. Any settings file can hold it, but Claude Code honors `"gateway"` only from the same sources as `forceLoginGatewayUrl`, the key for the gateway's URL.

```json
{
  "forceLoginMethod": "claudeai"
}
```